**Side by side: two payloads for `events->send()` in the Claude Managed Agents PHP SDK**

A prompt and a permission decision both reach a Managed Agents session through one beta method, `$client->beta->sessions->events->send($session->id, events: [...])`. Its `events` list accepts plain PHP arrays as well as typed params objects.

| | User message | Tool confirmation |
|---|---|---|
| Purpose | Gives the agent a request | Answers a tool call paused for approval |
| Form used here | Plain array | Typed object built with `::with()` |
| Fields | `type`, `content` | `result`, `toolUseID` |
| Values | `'user.message'` and a list of blocks | `'allow'` or `'deny'`, and the asking event's `id` |
| Timing | After the stream has been opened | Inside the stream loop, with the stream still open |

```php
use Anthropic\Beta\Sessions\Events\ManagedAgentsUserToolConfirmationEventParams;

$message = [
    'type' => 'user.message',
    'content' => [['type' => 'text', 'text' => 'Summarize the repo README']],
];
$client->beta->sessions->events->send($session->id, events: [$message]);

// later, when $event is a tool-use event with evaluatedPermission === 'ask'
$confirmation = ManagedAgentsUserToolConfirmationEventParams::with(
    result: approve($event) ? 'allow' : 'deny',
    toolUseID: $event->id,
);
$client->beta->sessions->events->send($session->id, events: [$confirmation]);
```

The message text sits inside a block within `content`, so even a one-line prompt is wrapped in a list.

`approve()` is not part of the SDK. You supply it, and it either puts the question to a person or applies a rule of your own. When nobody is attending the run, the answer is `deny`, and answering `allow` to every paused call is never appropriate.

This code needs PHP SDK 1.0.0 or later. Earlier versions require a `type:` argument on most `::with()` calls.